**Q: Can my code check whether a Claude model handles PDFs or batches before I send work to it? I've been hardcoding a feature list per model.**

You can read it from the API instead. Call the Get a Model endpoint of the Claude Models API, `GET /v1/models/{model_id}`, and look at the `capabilities` object. In the endpoint's example response, its keys are `async_tools`, `batch`, `citations`, `code_execution`, `context_management`, `effort`, `image_input`, `pdf_input`, `server_tools`, `structured_outputs` and `thinking`. Every one of them holds a boolean named `supported`:

```json
"pdf_input": {
  "supported": true
}
```

For your two cases, check `capabilities.pdf_input.supported` and `capabilities.batch.supported`. Four of the keys (`context_management`, `effort`, `server_tools` and `thinking`) also contain nested entries with flags of their own.